**`static_bearer` or `mcp_oauth`? I want whichever one handles token renewal for me.**

Pick `mcp_oauth`. A Claude Managed Agents vault, the store where Anthropic manages credentials on your behalf, has two credential types for MCP (Model Context Protocol) servers. Of the two, `mcp_oauth` is the one whose tokens are refreshed automatically, through the standard OAuth 2.0 `refresh_token` grant.

Both types are keyed by `mcp_server_url`, and with either one the token is injected when the agent connects to the server at that URL. The `access_token`, `refresh_token` and `client_secret` values that you supply are write-only, so API responses never return them.